**I thought `-v` on `ant apply` would be a version flag, but the plan output got much longer. What did I turn on?**

You enabled verbose output: `-v` is the short form of `--verbose`. The plan is the list of creates and updates that `ant apply` will make to your Claude API resources, such as agents, environments and deployments. Verbose mode adds two things to it: the resources that are unchanged, and the full values of fields.

That view is useful for confirming that a file is tracked and needs no update, or for reading a field's complete value. To inspect everything without applying anything or writing `claude-lock.json`, pair it with a dry run:

```bash
ant apply --dry-run -v .
```